# Design note: a report of organization-wide Plugin shares

**Goal.** For a given member-owned Plugin, show whether its owner has shared it with everyone in the organization, and the time attached to that share. The data comes from List Plugin Shares in the Claude Plugins API, which is limited to Claude Enterprise organizations without HIPAA readiness enabled.

**Base request.** The job starts from this curl call:

```bash
curl https://api.anthropic.com/v1/organizations/plugins/$PLUGIN_ID/shares \
    -H 'anthropic-version: 2026-10-21' \
    -H "Authorization: Bearer $ANTHROPIC_API_KEY"
```

**Headers.** The job sends `anthropic-version` and omits `anthropic-beta: ce-plugins-2026-09-01`. That beta header is optional: the endpoint takes it when present, and a request lacking it must include `anthropic-version`.

**Filtering.** The optional `target_type` query parameter narrows the list to a single kind of recipient. This report sets it to `organization`, which means every member:

```bash
curl "https://api.anthropic.com/v1/organizations/plugins/$PLUGIN_ID/shares?target_type=organization" \
    -H 'anthropic-version: 2026-10-21' \
    -H "Authorization: Bearer $ANTHROPIC_API_KEY"
```

The other two values, `rbac_group` (one RBAC Group) and `organization_member` (one member), would support companion reports on narrower shares.

**Labelling the date.** The column fed by `granted_at` is titled "Last granted" and not "First shared". The field normally holds the time the share was given, but changing a share's role in claude.ai re-grants the share, and `granted_at` then carries the time of that change. A recent timestamp therefore does not prove that the share is new, and the report avoids describing recently dated rows as newly shared Plugins.